A business reporter is drafting a story on banks and software that writes and summarizes text. His editor wants two numbers: how many firms are involved, and whether they say it pays.

Both appear in a 2026 NVIDIA survey, which Anthropic cites in its guide "Claude for the financial industry." The survey found that 61% of financial services firms were using or assessing generative AI. It also had 89% reporting that AI had increased revenue while lowering costs.

Accurate copy depends on the wording. The 61% figure combines firms already using generative AI with firms still assessing it, so it cannot be written up as a deployment rate. The 89% figure reflects what was reported to the survey, and it refers to AI, covering both higher revenue and lower costs. The attribution belongs to NVIDIA, dated 2026, with Anthropic's guide as the place he found it quoted.